`work.secret` holds the per-session secret of a claimed work item in the Python SDK for Claude Managed Agents (beta). That secret is what lets a self-hosted worker mount the session's memory stores. A webhook handler that claims items itself must forward it to `handle_item()` through `work_secret`. The TypeScript argument is `workSecret` and the Go one is `WorkSecret`. Workers that poll with `run()`, or `Run()` in Go, have the secret already and need no such argument.

```python
await client.beta.environments.work.worker(workdir="/workspace").handle_item(
    work_id=work.id,
    environment_id=environment_id,
    session_id=work.data.id,
    environment_key=environment_key,
    work_secret=work.secret,
)
```